**Comparison: phone number scopes for call queues and carrier resellers in Zoom Phone**

Two Zoom Phone tables in the Zoom plugin's granular scopes reference contain endpoints that handle phone numbers, under different scope names. The plugin is partner-built and lives in the anthropics/knowledge-work-plugins repository. Its reference file, `skills/oauth/references/granular-scopes.md`, maps Zoom API endpoints to granular OAuth scopes, credits Zoom's developer documentation page on granular OAuth scopes, and covers Call Logs, Call Queues and Carrier Reseller endpoints among others.

| Table | Endpoint | Scope before the suffix |
|---|---|---|
| Call Queues | Assign numbers to a call queue | `phone:write:call_queue_number` |
| Call Queues | Unassign a phone number | `phone:delete:call_queue_number` |
| Call Queues | Unassign all phone numbers | `phone:delete:call_queue_number` |
| Carrier Reseller | List phone numbers | `phone:read:list_carrier_numbers` |
| Carrier Reseller | Create phone numbers | `phone:write:carrier_number` |
| Carrier Reseller | Activate phone numbers | `phone:update:carrier_number` |
| Carrier Reseller | Delete a phone number | `phone:delete:carrier_number` |

The names in the right-hand column are incomplete as shown. Each is listed with `:admin` or `:master` appended, as in `phone:write:call_queue_number:admin` or `phone:update:carrier_number:master`. Neither the Call Queues table nor the Carrier Reseller table has a scope without one of those suffixes. The Call Logs table differs, because it lists unsuffixed scopes on the endpoints that act on a user's call logs, call history or AI call summary.

For call queues, one delete scope serves both unassigning a single number and unassigning all of them. Each of the four Carrier Reseller endpoints has a scope of its own, and activating numbers falls under `update`.